`bucket_name` must be a new name when you register a Google Cloud External Storage, Anthropic's record of your bucket for Enterprise Frontier Safeguards (beta) customer-owned storage. The Terraform file from the Claude Console is what creates the bucket. The field sits in `provider_config` of the Admin API request and follows these rules:

- It has 3 to 63 characters.
- It uses only lowercase letters, digits and hyphens.
- Its first and last characters are letters or digits.
- It doesn't begin with `goog` or include `google` anywhere.